Automating coding tasks and getting to market faster are the aims behind one large Japanese deployment of Claude Code, Anthropic's AI coding tool. The company involved has thousands of developers and millions of customers, and its more than 70 businesses cover e-commerce, travel, fintech, digital content and communications. That company is Rakuten, and Anthropic describes its use of Claude Code in a customer case study.